The editor of a programming blog has been generating technical articles with Claude. An early draft used emojis, so she added "DO NOT use emojis." Another mentioned that its author was an AI, so she added a line about that too. The prompt now ends in a long list of prohibitions, and she is about to add more.

More lines won't guarantee compliance. However many "DO NOT" constraints a single prompt contains, Claude may still sometimes use emojis, mention that it is an AI, or keep an unprofessional tone.

A chaining workflow, which splits work into smaller sequential requests, is the better fit. She sends the original prompt with all its constraints and accepts an imperfect article. She then sends a second request containing that article and specific revision instructions, such as finding and removing all emojis.